`io.github.your-username/` is the prefix that a Model Context Protocol (MCP) server's name must start with when it is published to the MCP Registry using GitHub authentication. The placeholder stands for the publisher's own username, so a user called `my-username` would set this in `server.json`:

```json
"name": "io.github.my-username/weather"
```

A name without that prefix makes publishing fail with "You do not have permission to publish this server". The MCP Registry is currently in preview.